"Comprehensive over brief, specific over generic" are the quality principles for drafting Sections 6-7 of a protocol adapted to one intervention and indication. The draft follows the structure and regulatory requirements of the template chosen in Step 2. Its content draws on similar trials, dosing information and safety profiles from the Step 1 research summary; on study design, endpoints and schedule of activities from the protocol draft so far; and on the type, name, classification and regulatory status in the intervention metadata. Anthropic's clinical-trial-protocol skill (anthropics/healthcare) sets these rules for its Step 3.